**Why the SDK refuses Claude's uploads**

If every upload naming a path or a document ID is rejected in an agent built on the beta SDK browser toolset, check whether a file policy was passed: without one, Anthropic's Python and TypeScript SDKs turn all such uploads away. The `file_upload` member also starts out disabled. Prepare a single directory containing nothing but the files for the task, and supply it through the policy. The class is `BetaLocalFilePolicy`, passed as `file_policy`, in Python, and `BetaNodeFilePolicy`, passed as `filePolicy`, in TypeScript.